Sending the same Claude Tag channel removal a second time produces a 404, since the Slack channel's identifier answers 404 from the moment the first request returns. A 400 is what a caller gets when the target is a group direct message, or when the channel holds configuration that this API does not manage. These status codes come from the Claude API's beta Remove Slack Channel endpoint, DELETE `/v1/organizations/claude_tag/slack_channels/{id}`.